A plumbing contractor named Rashid has a messy Friday afternoon. The technician scheduled for weekend emergencies has called in sick, another is covering with a different phone number, and last night's callers still need a response.

Kauneonga, a plugin for Claude made by Kauneonga LLC, covers these chores for people who use an answering service. From within Claude, a user can check their messages, set up follow-up To Dos, and update who's on call and how they're reached. The plugin works with the user's own client portal login.

For Rashid, the pieces line up with his list. He can check the messages the answering service took overnight, set up follow-up To Dos for the callers who need a call back, and update the on-call entry so that it names the covering technician and the way to reach that person. He does this with his own client portal login.